# The Capabilities Directory of the Claude Cookbooks

The Claude Cookbooks, kept in the GitHub repository anthropics/claude-cookbooks, provide code and guides that help developers build with Claude. Within that repository, the `capabilities` directory gathers guides that, in the words of its README, "showcase specific capabilities where Claude excels." Each guide takes a single capability and examines it in depth. Three themes recur in every one: the use cases the capability might serve, the prompt engineering techniques that optimize results, and the approaches available for evaluating how well Claude performs.

Seven guides are listed in the directory's README:

1. Classification with Claude
2. Retrieval Augmented Generation with Claude
3. Retrieval Augmented Generation with Contextual Embeddings
4. Summarization with Claude
5. Text-to-SQL with Claude
6. Knowledge Graph Construction with Claude
7. Content Policy Enforcement with Claude

Two of the seven titles name retrieval augmented generation, usually shortened to RAG. The remaining five are named for a task: classifying, summarizing, writing SQL, building a knowledge graph, and enforcing a content policy.

All seven share one way of getting started. A developer opens the directory of the guide they want and follows the instructions in the file named `guide.ipynb`. The guides are self-contained. Each one ships with the code, the data, and the evaluation scripts needed to reproduce its examples and experiments, so a reader interested only in Text-to-SQL can go straight to that guide's directory and work from its notebook.